Before you configure Enterprise Frontier Safeguards (in beta) on Claude Platform on AWS, the IAM principal you sign in with must be able to set up storage. It must also hold `sts:GetWebIdentityToken` and `sts:TagGetWebIdentityToken` from AWS STS. You can write these grants into your own policy one by one, leaving none out. The alternative is a single policy that already contains the storage permission and the STS pair, which is `AnthropicFullAccess`.